**Claude Tag channel setup** is the permission behind Claude Tag channel managers, an Enterprise plan feature built on custom roles. Adding the first manager to a Slack channel creates a custom role for that channel, named **Channel managers** plus the channel's name and ID, and the role carries this permission. It lets a member set up Claude in the channel without the Owner role. A custom role takes effect only for members who are on the **Custom roles** access level.